**`document_index` and `document_title` in citations**

`document_index` and `document_title` appear in every citation type that the Claude API returns: `char_location`, `page_location` and `content_block_location`. The index identifies the cited document by number, with 0 for the first document, and the title gives its name. When a request includes several documents, an application reads these fields to link each claim to the correct one. A citation of the second document, a PDF, includes:

```json
"document_index": 1,
"document_title": "PDF Document"
```